**Weird one: a variable exported in one script showed up in a different script, then vanished later. And my background dev server died. Bug?**

That's expected for `bash` in a cloud environment when a Claude Managed Agents session has async tools. All of a thread's scripts share that thread's shell, so a call can wait for the running one to end. The working directory and environment variables can carry over between calls, even across scripts. The shell can also restart at any time, so don't rely on either.

As for the server, a process that a call leaves in the background can stop when the sandbox gets no calls for a few minutes. It doesn't keep the session `running`, and it can outlive an interrupt.